A facilities coordinator at a co-working space wants to control where calls from the building's shared-space phone setup can go, separately from the settings for individual staff. The building's software contractor has to pick the permissions for that level.

Zoom Phone has a common area level for outbound calling, alongside the account, site and user levels. The Zoom plugin's granular OAuth scopes reference, in anthropics/knowledge-work-plugins, lists four scopes for it, each with an `:admin` or `:master` suffix:

- `phone:read:common_area_outbound_calling_rule`, to get countries and regions or list exception rules
- `phone:write:common_area_outbound_calling_rule`, to add an exception rule
- `phone:update:common_area_outbound_calling_rule`, to update countries or regions or an exception rule
- `phone:delete:common_area_outbound_calling_rule`, to delete an exception rule

A complete string includes the suffix, such as `phone:update:common_area_outbound_calling_rule:admin` or `phone:update:common_area_outbound_calling_rule:master`.